**Q: What's the difference between elicitation and sampling in MCP? They sound related.**

They share a trigger but ask for different things. According to the `build-mcp-server` skill in Anthropic's mcp-server-dev plugin, the server starts both in the middle of a tool call. Elicitation asks the user for input without the developer building any UI. Sampling is for cases where the tool's own logic needs LLM inference.

One caveat applies to elicitation. The skill says host support is new: Claude Code shipped it in v2.1.76 and Desktop is unconfirmed. The SDK throws if the client doesn't advertise the capability, so the skill says to always check `clientCapabilities.elicitation` first and have a fallback.